**Q: If I skip the pre-commit hook in anthropics/financial-services, I'd expect the version rule to still get checked on the pull request. True?**

True. The rule is that a branch's plugin `version` in `.claude-plugin/plugin.json` ends up exactly one patch ahead of `main`. The `pre-commit` hook applies it locally, and the `version-bump` GitHub Action enforces the same rule on pull requests as a backstop. You can bypass the hook for a single commit:

```
git commit --no-verify
```

That skips the local hook for that commit only, and the Action still applies to the PR. To read how the bump is worked out, open `scripts/version_bump.py`, where the bump logic lives.